Heating technicians describe a fault to a diagnostic app and get likely causes back. Since the switch from Claude Opus 4.6 to Claude Opus 4.7, tricky multi-symptom faults receive thin answers, and the developer keeps adding "dig deeper" paragraphs to the prompt.

The app runs at `medium` effort. Effort is the Messages API parameter that controls how many tokens Claude spends on a response. Claude Opus 4.7 respects effort levels more strictly than Claude Opus 4.6, especially at `low` and `medium`. At lower levels it scopes its work to what was asked rather than doing more than requested.

When Claude Opus 4.7 reasons shallowly on complex problems, raise effort rather than prompting around it. With the Python SDK:

```python
client = anthropic.Anthropic()

response = client.messages.create(
    model="claude-opus-4-7",
    max_tokens=4096,
    messages=[{"role": "user", "content": "Boiler short-cycles, pressure drops overnight, one radiator cold."}],
    output_config={"effort": "high"},
)
```